**Q: Our company runs Claude Desktop as a third-party deployment, and people keep asking me if Claude can build slide decks they can edit. Is there something I have to switch on?**

Yes. Claude Desktop v7.37095.0 (2026-11-24) added Design and Slides, in beta, for third-party (3P) deployments. With them, people can make designs and slide decks with Claude and edit them in the app. Both were off by default.

Turning them on takes more than one key. Set `artifactsEnabled`, and also set `artifactsDesignEnabled`, `artifactsSlidesEnabled` or both. For slide decks only, the pair is `artifactsEnabled` and `artifactsSlidesEnabled`. For designs only, it is `artifactsEnabled` and `artifactsDesignEnabled`. To offer both features, set all three keys.